**Q: Caps on multi-agent sessions in Claude Managed Agents?**

Delegation is depth 1 only. A coordinator's roster can list up to 20 unique agents, and a session can have up to 25 concurrent threads, where a thread is the context-isolated conversation that each agent runs in. The coordinator may call multiple copies of one agent.

Threads created for advisor consultations, where the primary thread asks an advisor model for guidance, don't count toward the 25. When you reach the cap, archive an idle thread to free a slot.